Four to six peers is the size of comparison set that Anthropic's financial-services repository (anthropics/financial-services on GitHub) specifies for a comps analysis, and the checklist there insists that they be "truly comparable". Candidates should match on business model, fall in a similar range of scale or market capitalization, belong to the same industry or sector, and be geographically comparable. These selection rules come from the peer-group step of the `/comps` slash command in the financial-analysis plugin.